**`aws-external-anthropic:AssumeConsole` in a policy statement**

`aws-external-anthropic:AssumeConsole` has no API route and no binding to a workspace ARN, so its statement needs `Resource: "*"`. What it authorizes is entry to the Claude Console for the principal's Claude Platform on AWS organization, using the AWS Console federation flow. Sign-in starts at the Claude Platform on AWS service page in the AWS Console. Reserve the action for principals who are allowed to see and act on the organization as a whole.